Priya runs a small software shop and needs two kinds of mail to go out: receipts after each purchase and a monthly announcement to customers. Her worry is that both will land in junk folders unread. While browsing the Claude marketplace, she finds Resend listed as a connector with an "Add to Claude" button.

Resend describes itself as "Email for developers." It presents itself as a service for delivering transactional and marketing emails at scale, which matches her two needs: receipts are transactional, and announcements are marketing. On her junk-folder worry, Resend's own pitch is that it is "The best way to reach humans instead of spam folders." That line is Resend's claim about its service. To use it from Claude, Priya selects "Add to Claude" on the Resend listing, which opens in a new tab.